At a marketing agency, staff complain that Claude joins conversations when nobody asked. A developer tries to fix it once for the whole Slack workspace by sending this in an Update Slack Workspace request:

```json
{"settings": {"reply_mode": {"type": "mention_only"}}}
```

The response is `400`. In the Claude Tag API (beta, for Claude Enterprise organizations only), `reply_mode` controls how Claude takes part in a channel, and only a channel stores it. A workspace's JSON always shows `null` for it, and any value other than `null` sent to a workspace is refused.

The agency has to send the same `settings` object through Update Slack Channel, once for each channel. With `mention_only`, Claude replies when a person @-mentions it, and it can still reply unmentioned in a thread that it's already part of. A channel that can't store a reply mode also returns `400` for a non-`null` value.